**Q: Deal Desk has both `starter/` and `solution/`. I assume the starter is a bare skeleton where I build the UI too?**

That assumption is mistaken. In Anthropic's Deal Desk workshop for Claude Managed Agents, `starter/` and `solution/` are identical Next.js apps with a single difference: whether the route handlers in `app/api/` are filled in. The UI, the event reducer and the provisioning are already done in `starter/`, and only its API route handlers are stubbed with TODOs. `solution/` is the finished reference to consult when you are stuck. You can compare the two at any time:

```bash
diff -ru starter/app/api solution/app/api
```